Nobody on Luis's infrastructure team is sure which monitoring and paging connections Claude can really reach. Phase 0 (Discover) of the `oncall-setup` skill in Anthropic's oncall-kit settles this by testing. Claude lists every tool or connection available in the session and probes each one read-only: it lists one dashboard, runs one trivial log query, lists the last 5 pages or incidents, and reads the repo's CODEOWNERS. It records what worked, what returned 403 and what doesn't exist.

Claude then writes `STACK.md` from `templates/STACK.md`, with one line mapping each capability, such as logs or paging, to a concrete connection, plus the probe result and any gaps. If Luis's channel lacks a pager, the gap might read "no pager connected — paging phase of routines will be skipped".